In the Compliance API's `ccr_agent_proxy_credential_updated` activity for a Claude Code agent proxy credential, the optional `updated_fields` array names the settings included in the update: "display_name", "host_constraint". The `display_name` field gives the name after the update. The optional `host_constraint` array is populated only when the update changed the host patterns; it includes at most 100 entries, and `host_constraint_truncated` indicates a larger configured set. Abridged:

```json
{
  "type": "ccr_agent_proxy_credential_updated",
  "display_name": "Example credential",
  "host_constraint": ["*.example.com"],
  "host_constraint_truncated": false,
  "updated_fields": ["host_constraint"]
}
```